**Will Jensen on Fountain's Claude implementation**

Will Jensen, Senior Director of Strategic Projects at the frontline workforce management platform Fountain, called the implementation of Claude "fast and straightforward." In Anthropic's case study he said: "We were able to get a working prototype live within a couple weeks and quickly expand to production use shortly after." He also said Claude's performance reduced the need for complex prompt engineering or fallback systems.